Eight kinds of objects can be both created and deleted by an AI assistant through paired tools: alarms (`create_alarm`, `delete_alarm`), check-ins (`create_check_in`, `delete_check_in`), dashboards (`create_dashboard`, `delete_dashboard`), fault comments (`create_fault_comment`, `delete_fault_comment`), ingestion keys (`create_ingestion_key`, `delete_ingestion_key`), integrations (`create_integration`, `delete_integration`), projects (`create_project`, `delete_project`) and sites (`create_site`, `delete_site`). These pairs appear in the tool list of Honeybadger's official MCP server, the Honeybadger plugin in the Claude marketplace.